**Q: Is there a way to pause my Claude Code hooks for a while without deleting them from my config?**

Use `disableAllHooks`, a Boolean that exists for this kind of temporary switch-off:

```json
{
  "disableAllHooks": true
}
```

It covers more than hooks, since any custom status line and any custom file suggestion command are turned off too. The key is unset by default, so hooks run. You can put it in any settings file: user, project, local, or managed. When several files set it, the value with the highest precedence wins.

One limit applies to your own files. Only managed settings, the ones an organization deploys, can disable managed hooks, so those keep running if you set the key anywhere else.